**Q: After `ant apply`, how do I get the environment ID and its key for the claude-quickstarts webhook demos?**

The ID comes from `claude-lock.json`, the lockfile that `ant apply .` writes in `managed-agents/self-hosted-sandboxes/webhook-demo/` of anthropics/claude-quickstarts. Resources in it are looked up by the file that declares them. This command prints the `env_...` ID of the self-hosted environment:

```sh
jq -r '.resources["./environments/webhook-demo.yaml"].id' claude-lock.json
```

The agent's ID is found the same way, with `./agents/webhook-demo.md` as the lookup path.

Getting the environment key is a separate step. You mint it in the Console: open Environments, select that environment, then go to Keys.